**Questions and answers: models and features in Claude Enterprise custom roles**

Custom roles are available on Enterprise plans and affect only members whose role is set to "Custom."

*Can a role limit which Claude models its members use?*
Yes. Open the role editor and go to the Models tab. It controls the models available to the role and the maximum effort level that members can select on each one. The role's default model and default effort level are set there too.

*A model is disabled for the whole organization. Can one role get it back?*
No. The organization-level model setting acts as the ceiling, and roles can grant only what is enabled beneath it.

*Can every model be turned off?*
Haiku models can't. They're always available.

*What happens when a member holds two roles with different model settings?*
Access adds up, so the member can use any model that either role grants. For effort, the highest cap that any of the roles allows is the one in force. Adding a stricter role therefore doesn't lower a cap that another role already gives.

*How does a member learn why a feature such as Claude Code or web search is unavailable?*
The feature looks greyed out or is hidden, and the message identifies the level. An organization-level shutoff shows "This feature is disabled for your organization." A feature missing from the member's roles shows "Contact your admin to request access to this feature."

*Why would someone sign in and see only settings?*
That happens when none of the member's custom roles grants access to any product. Sign-in takes them to their settings page, and there are no products to open.